**Q: I thought Claude only sees messages when you @-mention it. A coworker says it answered her without a tag. How?**

Your coworker is describing Claude Tag's proactivity controls. Claude reads a channel continuously, not just the messages that tag it, so it can notice when someone asks a question it can answer or describes work it could take on. The proactivity controls let you allow Claude to reply to such messages with no @-mention. Turning automatic replies on for a channel doesn't mean Claude answers everything, though. It weighs each message as it arrives and decides whether jumping in makes sense.